**Get Plugin Usage (Claude API, beta organization analytics)**

Get Plugin Usage is an endpoint in the beta organization analytics part of the Claude API. It is called with an HTTP GET request to this path:

```
GET /v1/organizations/analytics/plugins
```

The endpoint reports usage for a given day, broken down per plugin. Two kinds of usage are covered for each plugin: installs and invocations. Results come with pagination, meaning they are returned in pages.